**Signing in to Claude Code over SSH, in a devcontainer, or behind a firewall**

Remote SSH sessions, devcontainers and strict firewalls often block the localhost callback used during Claude Code sign-in. A manual route gets around the block: take the URL that the terminal prints, finish logging in with any browser, and paste the code you receive into the terminal. The symptom that calls for this manual flow is `/login` opening a browser while the terminal hangs on "Waiting for authentication…".